"Let's either be accurate or say nothing" is how Andrew Baker, Group CIO of Capitec, described the rule for anticipating a caller's problem. In keeping with it, the South African bank's call system stays quiet when it cannot tell what has gone wrong. When it does form a picture of the problem, that picture lives in memory only until the call finishes, at which point it is destroyed. The system is Capitec Pulse.